Plan on running `terraform apply` twice to remove a Slack channel from Claude Tag with Anthropic's Terraform provider. One run prepares the channel by switching off its protection and, in most cases, switching off Claude. The other run comes after the resource block has been deleted, and it performs the destroy, which can't be undone. The reason for the extra run is the deletion protection on `anthropic_beta_claude_tag_slack_channel`, controlled by `deletion_protection`. These resources use the Claude Tag API, which is in beta for Claude Enterprise organizations only.